`failed` is the `status` value that a `tool_result` block carries when an async tool loop on the Claude Messages API reports a tool error. Such a loop runs slow tools in the background and answers quick tools at once. If a quick tool breaks, or a slow one can't be started, the loop answers that call with a `failed` result and keeps going. Letting the error end the loop would discard Claude's response along with any late results (results sent after a call's first, running result) that were about to be sent.

```python
{
    "type": "tool_result",
    "tool_use_id": call.id,
    "content": "web: The test run could not start.",
    "status": "failed",
}
```